**I'm about to contact Anthropic about a refused Claude API request. The customer's profile shows no restriction or ban. What details should I send?**

Send two identifiers: the request ID of the refused request and the ID of the user profile it carried, which starts with `uprof_`.

What you saw isn't a contradiction. An `enforcement_status` of `unrestricted` means the user profile shows no open enforcement action, that is, no restriction or ban. Anthropic can still refuse a request carrying that profile's ID for a reason that `enforcement_status` and `enforcement_actions` don't show. Your code shouldn't treat `unrestricted` as a guarantee that the customer's requests will be served.